**Q: First time handling files with the Anthropic Python SDK! I guessed the beta method for sending a file would be called `create`, like it is for vaults. What should I use, and how do I list and remove files later?**

The method is named `upload`. On the beta resource `client.beta.files`, `upload(**params)` sends POST /v1/files and returns a `BetaFileMetadata`. To see your files, call `list(**params)`, which sends GET /v1/files and returns `SyncPageCursor[BetaFileMetadata]`. To remove one, call `delete(file_id)`, which sends DELETE /v1/files/{file_id} and returns a `BetaDeletedFile`. Uploading and listing share the path /v1/files and differ in HTTP verb.

```python
# client is your Anthropic Python SDK client
uploaded = client.beta.files.upload(**params)
files = client.beta.files.list(**params)
deleted = client.beta.files.delete(file_id)
```